# Two scopes of configuration in Claude Code

Claude Code keeps instructions, settings, skills and subagents in a directory named `.claude`, and the location of that directory decides its reach. A `.claude/` directory inside a project affects that project alone. Teams that use git share it by committing most of its files. The `~/.claude` directory in your home folder affects every project on the machine, and on Windows its path is `%USERPROFILE%\.claude`. These two reaches are called project scope and global scope.

Project-scope files do not all sit inside `.claude/`. Three of them belong at the repository root: `CLAUDE.md`, `.mcp.json` and `.worktreeinclude`. A typical repository looks like this:

```
my-repo/CLAUDE.md
my-repo/.mcp.json
my-repo/.worktreeinclude
my-repo/.claude/settings.json
my-repo/.claude/rules/
my-repo/.claude/skills/
```

Many file types, such as settings, skills and rules, can exist at either scope. A few have no project form and are found only under `~/.claude/`, outside any commit:

- `projects/<project>/memory/` stores auto memory, the notes Claude writes to itself across sessions. Although each project has its own memory directory, that directory lives in the home folder and not in the repository.
- `keybindings.json` stores custom keyboard shortcuts.
- `themes/*.json` stores custom color themes.

The home location is a default that you can change. When you want your personal settings, session history and plugins stored somewhere other than `~/.claude`, set the `CLAUDE_CONFIG_DIR` environment variable to the directory you prefer.